**Why an old effort level should not be copied to a new model**

A level such as `medium` may not stand for the same token allocation on two different Claude models, and the models may not share a default level either. Copying a tuned `output_config.effort` value across a migration therefore assumes something that may no longer be true. The better procedure on the Claude API is to look up the destination model's default effort and measure the levels anew from there, in a fresh effort sweep.